The role statement in a ticket routing prompt tells Claude what it is acting as. A typical one casts Claude as "a customer support ticket classification system." The prompt pairs this clearly defined role with an instruction to analyze the ticket content carefully and work out the customer's core intent and needs.

```text
You will be acting as a customer support ticket classification system.
```